A museum audio-guide company asks each museum to pay for its own Claude usage. At one museum, the curator who champions the product opens the approval link and finds nothing to select.

The feature involved is Linked billing, in beta on the Claude API, which connects the app to a customer's Claude organization so that the organization pays. Approval has a role requirement: whoever approves must be an Admin or Billing member of the organization being linked. If the person holds neither role in any Claude organization that's eligible to link, the approval page has no organization to offer, which can explain the curator's empty page. The audio-guide company should ask the museum to have someone with the Admin or Billing role in an eligible organization complete the approval.